Before his team builds shared browsing into a travel booking site, a product manager has to sketch the steps that a traveler and a support agent go through. He wants the order right so that each step gets a screen.

According to the `zoom-cobrowse-sdk` skill in the partner-built Zoom plugin (anthropics/knowledge-work-plugins), a Zoom Cobrowse SDK session follows this lifecycle: init → start → PIN → connect → end. Initialization comes first and the session starts next. The PIN stage follows, then the connection, and finally the session ends. The full customer and agent flow is in `concepts/session-lifecycle.md`.

His sketch should also allow for automatic endings. The skill says a session ends after an agent waits 3 minutes for a customer, when a refreshed page does not reconnect within 2 minutes, or after 2 failed reconnection attempts.